At a manufacturing firm, every engineer who works with the maintenance agents shares one key pasted into a team chat. The developer would prefer that people use their company login and that permissions follow the teams they belong to.

Single sign-on covers this. It is an optional feature found only in self-hosted Claude Managed Agents, not in the hosted service. The server accepts tokens from your OpenID Connect identity provider and assigns roles by group, so the firm's groups determine each engineer's role.

Adopting it doesn't break existing automation, because the server API key keeps working. The firm's scripts can go on using that key while engineers present tokens from the identity provider.